When a command in a Claude Code cloud session can't see a value you defined on its cloud environment, check the variable's name. Most values become ordinary environment variables that are readable by any command Claude runs, but certain names are held back. In an Anthropic-hosted environment, model provider credentials, `ANTHROPIC_API_KEY` among them, are withheld from commands. Claude Code also reserves a group of variables for exporting its own telemetry: those whose names match `OTEL_*`.